# Troubleshooting: getting the final message from a `BetaToolRunner`

These entries cover the Anthropic TypeScript SDK's beta tool runner, the `BetaToolRunner` object returned by `anthropic.beta.messages.toolRunner()`. It can be iterated with `for await`, and it offers several ways to obtain the last message of the conversation.

## I called `done()` without iterating the runner

`done()` waits for the conversation to complete and returns the final message, but it does not read the stream eagerly. Use it after consuming the iterator:

```ts
for await (const message of runner) {
  console.log('Message:', message);
}

const finalMessage = await runner.done();
```

When the intermediate messages are of no interest, switch to `runUntilDone()`. It also waits for the conversation and returns the final assistant message, and it differs from `done()` in reading the stream eagerly.

```ts
const finalMessage = await runner.runUntilDone();
```

## A colleague wrote `await runner` with no method call

That code is valid. The runner is directly awaitable, and `const finalMessage = await runner;` is equivalent to calling `.runUntilDone()`. It is therefore the eager form, not a shorthand for `done()`.

## The promise from `done()` rejected

A rejection means that the run failed. One case is easy to overlook: leaving the loop over a stream that has failed also counts as failure, and the promise rejects then too. Catch the rejection where you await `done()`.

## Do I need a new runner after a failure?

No. Once a run has failed, the same runner can be iterated again. Call `done()` afresh for the second attempt, because a later call returns the promise that belongs to the next run.